A science journalist is writing about why anyone outside a lab should care that researchers spend fewer hours on forms. He needs an argument that links paperwork to patients. Anthropic's case study of Bluenote, a company that builds Claude-powered AI agents for life sciences organizations, makes one: "Every hour saved from administrative tasks is an hour that scientists can dedicate to innovation." The case study says the collaboration between Bluenote and Anthropic represents hope for patients waiting for life-saving treatments. It then describes a future in which AI augments human expertise, so that medical breakthroughs happen faster and reach those who need them most. The journalist can quote the line about hours as the case study's argument, and he should describe the faster breakthroughs as its vision of the future.